For offline tests, the developer of a karaoke-playlist assistant runs a stand-in server on her laptop and wants her usual terminal commands to go there. Her production setup uses Claude Models on Google Cloud (Anthropic managed), and she wonders whether the same switch applies.

The `ant` CLI for Claude Platform has a global `--base-url` flag that overrides the API base URL, which covers the laptop case:

```bash
ant models list --base-url http://localhost:8080
```

Production needs different flags. For Claude Models on Google Cloud (Anthropic managed), `ant` provides four settings: `--google-cloud-project`, `--google-cloud-workspace-id`, `--google-cloud-location` and `--google-cloud-base-url`. These are used instead of `--base-url` and `--workspace-id`, so her Google Cloud commands should leave those two general flags out.